**Q: Provisioning the box for a computer use agent today. Admin rights and open internet would be easiest. Any reason not to?**

Yes, both choices work against the recommended precautions. The computer use tool hands Claude mouse and keyboard control of whatever environment you connect, so give it a dedicated virtual machine or container with minimal privileges. That setup helps prevent direct attacks on the system, and it guards against accidents as well.

For the network, replace open access with an allowlist of domains. Computer use risks are heightened when Claude interacts with the internet, and limiting the reachable sites cuts exposure to malicious content. If the agent's task involves three sites, list those three domains.